# Payment Lag and Confidence Bands in the cash-flow-snapshot Skill

A cash flow forecast depends on when money arrives as well as on how much arrives. The cash-flow-snapshot skill, part of Anthropic's Small Business plugin, addresses timing through payment lag, the delay before a payment settles. Two entries in the skill's gotchas.md file concern how that lag is measured and used.

The first concerns PayPal. A simple forecast might assume that all PayPal receipts settle in 1–2 business days, and gotchas.md rejects that shortcut. Its reasoning is that disputes, new sellers and high-value transactions are each subject to different holds at PayPal, so one flat settlement figure yields inflow timing that is overconfident. The skill tells Claude to measure the lag from the PayPal transaction history instead, using actual pairs of dates:

```
transaction_date → completed_date
```

From those pairs come a mean and a standard deviation, which are to be used per customer or per transaction type.

The second entry concerns the confidence band, whose formula divides the standard deviation by the mean payment lag. That division fails when the mean is 0, which happens with immediate-payment customers like Square POS. The result is either a divide-by-zero error or an infinite band.

To avoid this, the skill sets a threshold. Whenever the mean lag is ≤ 1 day, `band_pct` is set to 5%, a value the file describes as reflecting "low variance, near-immediate settlement", and the division is not attempted. The rule covers every mean lag up to and including one day, so it applies to small nonzero means as well as to a mean of exactly 0.